**Timeline: the life of a normalization rule in `data-consolidate`**

The `data-consolidate` skill in Claude for Manufacturing rebuilds a plant's joined dataset on each run, including overnight runs. A normalization rule, which lets two spellings of a key such as `4471B` and `PN-4471-B` match, moves through these stages.

**First run: proposed.** The pending rule leads the reply and the data quality report in a bold block titled **DECISION REQUIRED: APPROVE OR REJECT**, and the full report keeps every section it had. The block states the exact pair, the reason for the proposal and its limits, the affected rows and quantities, the effect of approving and of rejecting, and the reply being requested. Orphans, duplicates and missing units are never folded into it.

**The user answers.** A yes reaches only what the user has seen. "Apply them all" covers each mismatch class already shown in the conversation with its rule, count and example rows; a class not yet shown gets presented and asked about first. Duplicate keys, orphans and genuine one-sided records are not applied by any yes.

**After a yes: recorded.** The rule is written to the profile's `### Approved normalizations` list with four items: the rule, both spellings, who said yes, and the date.

**Later runs.** Each one applies the rules on that list and only those. Without the list, every overnight rebuild would re-propose the same fixes. An approved rule displays as **APPROVED** and is never asked about again.

**After a rejection.** The records remain unmatched, and Claude is told not to propose the rule a second time.

**No decisions left.** When nothing is pending, the skill has Claude state that in a single line and open with the real next action.